**CloudTrail shows a few access-denied errors every time someone checks our KMS key in Claude. Did I break the key policy?**

Probably not, if the count matches the normal pattern. Every time Claude checks an AWS KMS key used as a customer-managed encryption key (CMEK), four access-denied errors are added to AWS CloudTrail. Those four entries are expected, so they don't by themselves mean the policy needs changing. If they clutter your logs, you can filter them out.